**Who can use the Plugins API**

The Plugins API, which includes Validate Plugin Marketplace Repository (`POST /v1/organizations/plugin_marketplaces/validate_repository`) for checking whether a GitHub-hosted plugin marketplace would synchronize into claude.ai, is available to Claude Enterprise organizations only. Claude Platform organizations, also called Claude Console organizations, do not have it. Organizations with HIPAA readiness enabled are excluded as well.